A nightly job that summarizes code changes for a small game studio came back empty, and Tomás, who maintains it, assumed that nothing had been sent to Claude at all. His command is a non-interactive Claude Code run (`claude -p`) that names an MCP tool with `--permission-prompt-tool` to make permission decisions, and the log says that the tool was not found.

His assumption is wrong. When the tool passed to `--permission-prompt-tool` isn't among the connected MCP tools, Claude Code still sends the prompt. The run exits with the "MCP tool ... not found" error and exit code 1 on the first tool call, so it produces no answer even though the request was made. Tomás can have his script check for exit code 1 and that error text, then fix either the server's connection or the tool name.